Ben, a build administrator, runs Claude Code against many repositories and starts it so that each repository's own configuration is left out. On one older machine, though, a repository's guidance still showed up after Claude opened certain files.

The control involved is `--setting-sources`. When `project` is excluded from it, Claude Code skips project rules, the markdown instruction files in a project's `.claude/rules/` directory.

Version explains the odd machine. Before Claude Code v2.1.211, rules that load on demand were loaded even when `project` was excluded. That group included path-scoped rules, which apply only to files matching their `paths` field, and rules in nested `.claude/rules/` directories. Ben should run Claude Code v2.1.211 or later on every machine, so that excluding `project` keeps those on-demand rules out too.